`client.Beta.Organization.ClaudeTag.Bundles.Targets`, the beta resource for a Claude Tag bundle's targets in the Anthropic Go SDK, lists four methods: `New`, `Get`, `List` and `Delete`. No `Update` appears among them. Its siblings `Credentials` and `Domains` are fuller, since each lists five methods, namely `New`, `Get`, `Update`, `List` and `Delete`.

```text
Bundles.Targets      New  Get          List  Delete
Bundles.Credentials  New  Get  Update  List  Delete
Bundles.Domains      New  Get  Update  List  Delete
```